A very large Claude batch that relies on web search may finish more slowly. Many batch requests running at once could use up an organization's web-search rate limit, and the batch worker paces searches to prevent that. Requests held back this way are retried by the batch itself, with no retry code required for them. The mechanism is the per-organization throttle on `web_search` in the Message Batches API.